# Rollout checklist: Claude Code artifacts on Team and Enterprise plans

This checklist is for an Owner preparing an organization to use artifacts, the interactive pages that Claude Code publishes to claude.ai.

- [ ] **Know the default.** Team and Enterprise plans have artifacts on by default, and an Owner can turn them off for the whole organization in claude.ai admin settings. Artifacts are also available on Pro, Max, and Ultra, where admin management doesn't apply and each artifact stays private to its creator until shared.

- [ ] **Check organization policy.** Artifacts require that neither HIPAA nor Zero Data Retention is enabled for the organization.

- [ ] **Check encryption keys.** Customer-managed encryption keys (CMEK) reverse the default. In a CMEK organization artifacts are off until an Owner turns them on.

- [ ] **Open the network path.** Claude Code fetches the policy that says whether artifacts are allowed from `api.anthropic.com`. Any proxy, VPN, or web filter has to let that host through, because artifacts are unavailable whenever the policy can't be loaded. Claude Code retries in the background and makes artifacts available once the policy loads and allows them.

- [ ] **Confirm the surfaces in use.** Members can publish from the CLI, the VS Code extension, a cloud session, or the Claude desktop app (version 1.13576.0 or later).

- [ ] **Note the two conditional surfaces.** Claude Tag sessions publish only if Claude Tag and artifacts are both enabled for the organization. A `claude remote-control` session publishes only when the member started it personally, on Claude Code v2.1.281 or later.